Full control over each tool call means that a Go program talking to the Claude API does the loop's work itself. It tells Claude which tools exist, looks at why each response ended, runs whatever was requested, and reports the outputs in the next request. In Anthropic's Go SDK, the tools are described with `ToolParam`, the reason a response ended is read from `StopReason`, the execution happens in the application's own code, and the outputs travel back as `tool_result` blocks. Together these four steps are the manual loop, the alternative to the beta tool runner.